**Q: Python Agent SDK: how does my permission callback know why it's being asked?**

Check `blocked_path` and `decision_reason` on the `ToolPermissionContext` that the Python Agent SDK passes to `can_use_tool`.

`blocked_path` is the file path that triggered the permission request, when one applies. A Bash command that tries to access a path outside the allowed directories is one example. `decision_reason` states why the request was triggered. When a PreToolUse hook returned `"ask"`, the hook's `permissionDecisionReason` is forwarded into this field.

Both are typed `str | None`, so test them before use:

```python
async def can_use_tool(tool_name, input_data, context):
    if context.blocked_path:
        print(f"Path: {context.blocked_path}")
    if context.decision_reason:
        print(f"Reason: {context.decision_reason}")
    return PermissionResultDeny(message="Not approved")
```